A club treasurer has a registration form whose boxes are clearly labeled on paper, yet internally carry names like `Text1` and `Field_7`. The form-filling workflow of the view-pdf skill, in Anthropic's pdf-viewer plugin, handles this case. Unlike headless form tools, it gives live visual feedback and copes with cryptic or unnamed fields whose labels are printed on the page rather than stored in field metadata. Claude inspects the `formFields` returned by `display_pdf`, which give each field's name, type, page and bounding box. When names are cryptic, it runs `get_screenshot` on the pages and matches bounding boxes to the visual labels. It asks her for values using those visual labels, or infers them from context. Then it runs `fill_form` and `get_screenshot`, and she confirms or edits directly in the viewer.